Claude Code inside Claude Desktop on third-party (3P) contacts `api.anthropic.com` to send usage telemetry and to check Anthropic's list of plugins for plugin updates. At startup it also reads Anthropic's list of MCP servers from that host, though only on the Gateway and Claude API providers. Analytics events go to `claude.ai`. These connections count as non-essential telemetry, and both hosts belong on the perimeter firewall allowlist while `disableNonessentialTelemetry` is `false`.